**Jamf's license growth and Skills creators**

Jamf's rollout of Claude Enterprise grew from 1,000 to 2,000 licenses in two months, according to Anthropic's case study on the Apple device management company. The same case study counts 208 Jamf employees who were actively creating and sharing reusable Claude Skills. Those creators included staff in HR, Legal and Enterprise Transformation.